Formatting files with Prettier after Claude Code edits them takes one hook entry. The entry's command reads the file path with `jq -r '.tool_input.file_path'` and then runs Prettier through `npx` with the `--write` and `--ignore-unknown` flags. Its `matcher` is `Edit|Write`:

```json
{"matcher": "Edit|Write", "hooks": [{"type": "command", "command": "f=$(jq -r '.tool_input.file_path') && npx prettier --write --ignore-unknown \"$f\""}]}
```

In a Claude Code settings file, this entry belongs in the array under the `PostToolUse` event key inside `hooks`.